**Planned MCP SDK support for `offline_access` handling**

Client-side handling of `offline_access`, the scope used to request refresh tokens, was planned for two official Model Context Protocol (MCP) SDKs: TypeScript and Python. Alongside them, an Authorization Server example was to show how client capabilities are checked, and a client conformance test was to make SDK implementations easy to validate. All four were promised as reference implementations by SEP-2207, OIDC-Flavored Refresh Token Guidance, created on 2026-02-04.